**Folding an earlier summary into a newer one**

A `claude-fable-5-1` session holds a compaction block followed by turns 11 to 30. The application sends the block with turns 11 to 26 to the Claude API for another summary. What returns spans both the earlier summary and those sixteen turns, while turns 27 to 30 are now the kept turns behind it. Their thinking was generated with the first block in place, so it is bound to that block, and it survives as long as the later summary meets the kept-thinking conditions. This pattern is repeated compaction, available in beta under `compact-2026-09-04`.